**We just moved to monthly invoicing for our Claude Console organization. What goes on the invoice, when does it come, and how do we pay it?**

Anthropic aggregates your usage across API calls, Console usage, and any other services associated with your account, then bills the total at its standard pay-as-you-go pricing. The invoice comes from Stripe and arrives at the end of each calendar month. To pay it, enter your payment details in Stripe. If you want to see what's accumulating before then, the Billing page in the Claude Console (platform.claude.com/spending/billing) shows charges for the current billing period. All of this applies to organizations whose invoicing arrangement was set up through Anthropic's Sales team.